After switching its model ID from Claude Fable 5.1 to Claude Fable 5.2, a warehouse-operations agent fails three integration tests, each with a 400 error, and the developer wants a list of suspects.

The November 9, 2026 launch of Claude Fable 5.2 and Claude Mythos 5.2 brought three new causes of a 400 on these models:

1. **Prefix check.** With `prefix_mismatch_behavior` unset, a request that failed this check got a 400 on every account. Code that changes `system`, `tools`, or earlier messages needed review.
2. **Older computer tool.** `computer_20251124` returned a 400 everywhere except Amazon Bedrock. The fix was the computer use toolset.
3. **Advisor pairing.** As advisor tool executors (the model that does the work and consults an advisor), these models accepted only Claude Fable 5.2 or Claude Mythos 5.2 as the advisor. Any other advisor returned a 400.